A market-research startup runs long Claude jobs from a .NET worker and wants to give each job a token allowance. Until now the developer has only tallied usage in a spreadsheet after the fact.

Task budgets on Claude Platform let a request state a budget in tokens. In the Anthropic C# SDK the setting lives on `BetaOutputConfig`, in a property named `TaskBudget` whose type is `BetaTokenTaskBudget`. The shape is `TaskBudget = new BetaTokenTaskBudget { ... }`, with the braces holding the budget's settings.

Task budgets are a beta feature, and that decides the rest of the code. The worker calls `client.Beta.Messages.*` and imports `Anthropic.Models.Beta.Messages`. Its `MessageCreateParams` must come from that namespace, since `Anthropic.Models.Messages` has a class of the same name meant for the non-beta `client.Messages.*` path.